**Q: Our CRM sync rewrites customer details every night. I planned to push those updates to each customer's EFS-marked user profile too. Fine?**

Leave the user profiles out of the nightly sync. Once you've set up a customer's user profile for Enterprise Frontier Safeguards (EFS), it shouldn't change. When a change really is needed, the limit is one change in any 30-day period, and a nightly job could exceed that on its second run.

A related rule applies if your sync ever reassigns records between accounts. The EFS eligibility mark you place on a user profile covers that one customer only. Never reuse a marked user profile for a different customer; each customer gets their own.